`clear_tool_inputs` decides whether tool calls are cleared together with their results. It belongs to the `clear_tool_uses_20250919` strategy of context editing, a beta Claude API feature. At `true`, the API clears the tool calls, meaning the tool use parameters, as well as the tool results. Without that setting the strategy follows its default and clears tool results only, leaving the calls' parameters in place.